`next_page` is the pagination token in responses from the Compliance API remote session list, `GET /v1/compliance/apps/sessions/remote` (Claude Enterprise only). Send its value as the `page` query parameter of the following request, and finish once it comes back `null`. Page size is set by `limit`, which defaults to 100 and cannot exceed 500. Under the default `order_by=created_at`, sessions arrive in reverse chronological order, so the most recently created ones appear first.